Headings, tables, footnotes and equations are the four elements named as coming through as real ones when Markdown is converted to a .docx file, so that editing can continue in Word. That output is what Pagespool's Markdown to Word plugin, listed in the Claude marketplace, says it delivers from notes, a README or an answer from the chat.